**The longer each wait, the worse refreshing fares**

When someone leaves a gap before each message, holding a short-lived cache open grows costly as the gaps lengthen. Paired against the matching 1-hour prompt cache session on Claude Sonnet 5.5, Anthropic found a premium of 64% to 80% with 45-minute gaps. With 20-minute gaps it ran from roughly zero to 16%, and with 6-minute gaps from roughly zero to 10%. Only two sessions support that last figure and three support each of the others. The strategy paying this premium was keep-alive requests on the Claude API's 5-minute prompt cache.